**Worked example: sending an MSA with /signature-request**

Suppose an in-house lawyer using Anthropic's Legal Productivity Plugin runs /signature-request and identifies the contract as "The Acme Corp MSA we finalized yesterday". A plain-language reference like this is one of three accepted inputs. A PDF or DOCX upload would also work, as would a URL to cloud storage or a CLM (contract lifecycle management system).

After the pre-signature checklist, the skill has Claude gather the signing details: signers' names, emails and titles, sequential or parallel order, any internal approval needed before the counterparty signs, and the CC recipients for the executed copy. Assume two signers in sequence and a connected e-signature tool (`~~e-signature`). Claude is then told to create the envelope or request, set signing fields and order, add any required initials or date fields, and send it.

The result is reported in the "Signature Request" template, which includes these parts:

```markdown
### Pre-Signature Check: [PASS / ISSUES FOUND]
[List any issues that need attention before sending]

### Signing Configuration
| Order | Signer | Email | Role |
|---|---|---|---|
| 1 | [Name] | [email] | [Party A Authorized Signatory] |
| 2 | [Name] | [email] | [Party B Authorized Signatory] |
```

Document details (type, parties, pages) come before these, and CC recipients, status and next steps follow. Here the type is MSA, and the matching status is "Sent for signature" rather than "Ready to send" or "Issues to resolve first". Next steps state what to expect after sending, the expected turnaround time, and the follow-up if the document is not signed within a given number of days.

Two of the skill's tips apply as well: confirm that each signer is authorized to bind their organization, and file the executed copy in cloud storage or the CLM immediately after execution.